**When I loop over Claude Enterprise effective spend limits in Python, what should I guard against before printing each row?**

Handle two cases. Confirm that the row's scope type is `user` before touching `scope.user_id`, and supply a label for members with no limit, whose `amount` is null:

```python
client = anthropic.Anthropic()

for effective_limit in client.beta.organization.spend_limits.effective.list(limit=20):
    scope = effective_limit.scope
    if scope.type == "user":
        amount = effective_limit.amount or "unlimited"
        print(f"{scope.user_id}: {effective_limit.period_to_date_spend} of {amount}")
```

Each printed line shows a member's spend so far against their monthly limit. The Spend Limits API gives those values as strings in minor units of the billing currency (cents for USD). The call needs an Enterprise Admin API key with `read:spend_limits`, read from `ANTHROPIC_API_KEY`.